**Which EFS bucket statuses include health fields?**

*I'm writing types for the Admin API storage response on Amazon S3. Beyond `status.type`, what tells me whether the last check passed, and when it ran?*

Two extra fields in `status` cover that. For a customer-owned Amazon S3 bucket in Enterprise Frontier Safeguards (EFS, in beta), they come with the `available`, `active`, and `draining` types. `healthy` says whether the bucket passed its latest check, and `last_checked_at` says when that check ran. When the type is `available` or `active` and `healthy` is `false`, the Claude Console displays **Failed last check**. That display rule doesn't extend to `draining`: such a bucket stays Draining even if it fails the check. Note also that `healthy` can stay `true` after a bucket stops working.